A UX designer wants to see how a layout holds up with realistic content, and also wants something clickable to put in front of users, but no developer is free to help. Canva, the design and collaboration platform, handles both problems with Claude, according to Anthropic's customer story about the company. Designers at Canva use Claude to simulate and iterate user testing of Canva templates, the company's ready-made designs. Claude populates the templates with content taken from screenshots, so designers can see them filled in and refine them. Canva teams also use Claude to build interactive components that can be tested with real users without developer resources. The story lists these two uses as design prototyping and component building.